A cloud administrator supporting a language-tutoring app is creating an AWS encryption key for the company's Claude data and messages the app's developer: "Which ID goes in the policy?" For customer-managed encryption keys (CMEK) with AWS KMS, whoever creates the key needs the Anthropic organization ID. The value is the UUID alone, without the `org_` prefix.

The developer can copy it from either of two places. In the Claude Console, it is on the Organization page at platform.claude.com/settings/organization. In claude.ai, it is on the **Organization and access** page under **Organization settings**. The administrator then puts the UUID in place of `<ORGANIZATION_UUID>` in this line of the key policy's condition:

```json
"kms:EncryptionContext:anthropic:org_uuid": ["<ORGANIZATION_UUID>"]
```